# Bedrock Agents in the Anthropic Go SDK

The Anthropic Go SDK (anthropic-sdk-go) has a beta namespace, `client.Beta.Bedrock`, that groups three resources: `Agents`, `Sessions` and `MemoryStores`. Params types in it start with `anthropic.BetaBedrock...`, and most response types start with `anthropic.BetaManagedAgentsBedrock...`. The `Agents` resource follows this pattern throughout.

An agent is created with `client.Beta.Bedrock.Agents.New`, which takes a context and an `anthropic.BetaBedrockAgentNewParams`, sends POST /v1/agents, and returns `(*anthropic.BetaManagedAgentsBedrockAgent, error)`. An existing agent is addressed by its `agentID` string. `Get` reads it with GET /v1/agents/{agent_id}, and `Update` changes it with POST to that same path. Both return `*anthropic.BetaManagedAgentsBedrockAgent`.

| Method | Params type | HTTP call |
|---|---|---|
| `New` | `BetaBedrockAgentNewParams` | POST /v1/agents |
| `Get` | `BetaBedrockAgentGetParams` | GET /v1/agents/{agent_id} |
| `Update` | `BetaBedrockAgentUpdateParams` | POST /v1/agents/{agent_id} |
| `List` | `BetaBedrockAgentListParams` | GET /v1/agents |
| `Archive` | `BetaBedrockAgentArchiveParams` | POST /v1/agents/{agent_id}/archive |
| `Versions.List` | `BetaBedrockAgentVersionListParams` | GET /v1/agents/{agent_id}/versions |

`client.Beta.Bedrock.Agents` has no `Delete` method. It does have `Archive`, which takes the `agentID` and a `body` argument and returns the agent as `*anthropic.BetaManagedAgentsBedrockAgent`.

Listing uses a different element type from the single-agent calls. `Agents.List` and `Agents.Versions.List` both return `*pagination.PageCursor[anthropic.BetaManagedAgentsBedrockAgentListItem]`, so a function written for a page of agents also accepts a page of one agent's versions. `Versions.List` needs the `agentID`, while `Agents.List` takes only the context and its params.